An "Approve purchase order?" prompt appears in a restaurant supply app, and the developer's logs show something odd: one agent has run into the spending cap, but the overall job says it is waiting for a person.

Both states are correct in a multiagent session of Claude Managed Agents (beta). When one thread waits on `requires_action` and another is paused at `budget_reached`, the session reports `requires_action`, because a pending ask outranks the cap.

The app should still let the manager answer. The answer is a settle event, one that resolves work already in progress, and the session budget does not block it. Events such as `user.tool_confirmation` and `user.custom_tool_result` belong to that group. Resuming the work that the budget paused is a separate step: change or remove the budget.